`tools`, the array in which a Claude Managed Agents (beta) agent lists what it can call, accepts up to 256 entries. The built-in toolset takes one of them, and each MCP tool that a self-hosted sandbox worker serves as a custom tool takes one of its own. With the built-in toolset present, 255 entries remain for wrapped tools. In the Python list below, `custom_tools` holds the custom tool declarations and may contain no more than 255 items:

```python
tools = [
    {"type": "agent_toolset_20260401"},  # 1 entry
    *custom_tools,                       # 1 entry per wrapped tool
]
```